Scheduled deletion of a customer-managed encryption key (CMEK) in your key management service (KMS) belongs to the same category as immediate deletion, and so does destroying the key material. For data in Claude, all three actions have one result: Anthropic can't recover what the key protects. Anthropic also can't undo the action for you, because it keeps no copy of your key.